**Reinstalling PyTorch to match the installed CUDA**

Reinstalling PyTorch so that it matches the CUDA version on the system is the fix for a GPU problem that can occur with any version. Anthropic's bio-research plugin names this problem "CUDA version mismatch" in the known compatibility issues table of its scvi-tools `environment_setup.md`, in the knowledge-work-plugins repository. The same file checks the CUDA version with `nvidia-smi` and `nvcc --version`, and gives one PyTorch command per version, such as this one for CUDA 11.8:

```bash
pip install torch --index-url https://download.pytorch.org/whl/cu118
```